Mei deleted an option from her container's start command so that it would use its own repository credentials, but she remembers a colleague also configuring the same behavior somewhere in the Kubernetes manifests.

Her containers are runners for a Claude Code self-hosted environment, in public beta on Team and Enterprise plans, and the option was `--use-anthropic-git-proxy`. The Anthropic git proxy, which has Anthropic serve git for sessions, can be turned on by that flag or by the environment variable `CLAUDE_RUNNER_USE_GIT_PROXY=1`, so both must go. She removes the flag from the runner's command and deletes the variable wherever it was set in the runner's environment, such as a pod spec or Compose file. In a shell, she runs:

```bash
unset CLAUDE_RUNNER_USE_GIT_PROXY
```

She still has to supply git credentials, open the network path to each git host, and restart the runners.